Does a person see the reply arrive piece by piece? For a Claude application, the answer decides whether the delay before the first text or tool call is a useful number. In a chat that streams, someone is watching the response come in, and that delay is the wait that usually matters. Where the application doesn't stream, the same figure carries little meaning until streaming is in place. The metric is time to first output, or TTFT, one of two that `/claude-api latency-optimize` offers.